An HTTP status code doesn't always settle whether the Anthropic C# SDK sends a Claude API request again. A 5xx server error is normally retried, but a response can tell the SDK not to, and a response can also ask for a retry that its status wouldn't trigger. The override is a header holding `true` or `false`, named `x-should-retry`, and the SDK follows it in place of the status. For the pause before the next attempt, the SDK uses either the wait given in the `retry-after` header or a short exponential backoff.